**Q: My background session in Claude Code says `Not logged in`, but plain `claude` in a terminal works fine. What gives?**

First confirm that you have run `/login` or configured an API key. After that, replace the supervisor, the process that hosts the background sessions you manage in agent view (a research preview). Stop it while keeping its workers:

```bash
claude daemon stop --any --keep-workers
```

Within about a minute of stopping it, run `claude agents` in your shell so that a fresh supervisor starts. If your credentials come from an environment variable such as `CLAUDE_CODE_OAUTH_TOKEN`, use a shell where it is set. Finally, restart the affected session with `claude respawn <id>` and send your message again.